Anthropic's Applied AI team works for customers on a daily basis, and much of what it does in that work has been collected in one place. Someone who wants practices drawn from real customer work, aimed at transforming the software development lifecycle (SDLC), can find many of them consolidated in a Claude Academy guide called the AI-native SDLC playbook.